A property-management firm gives its developer a Claude API key that isn't tied to any single workspace. His Java service for sorting maintenance requests should run in one particular workspace, and his current one-line client setup has no place to say which.

For a key that is not scoped to one workspace, the Anthropic Java SDK client names the workspace with the `anthropic-workspace-id` header. He switches to the builder, keeps loading credentials from the environment with `.fromEnv()`, and adds the header with `.putHeader(...)`:

```java
import com.anthropic.client.AnthropicClient;
import com.anthropic.client.okhttp.AnthropicOkHttpClient;

AnthropicClient client = AnthropicOkHttpClient.builder()
    .fromEnv()
    .putHeader("anthropic-workspace-id", "wrkspc_...")
    .build();
```

The header's value is the workspace id, shown here as the placeholder `wrkspc_...`. It is set once, when the client is built.